**Second create went through. Which response do I trust?**

*Quick one. First Create a plugin request: connection reset, no response. Second, identical request: success. Do I still need to hunt for leftovers from attempt one?*

Go on with the second response. In the Plugins API on Claude Platform, a successful resend tells you that the first attempt almost certainly stored nothing. A marketplace normally holds only one plugin with a given name, so had the first request created the plugin, you would expect `409 plugin_name_taken` rather than success.

Note that the guarantee is "almost certainly", not absolute. This reasoning is also specific to Create a plugin. A successful resend of Create a version proves nothing about the earlier attempt, since a plugin can hold two identical versions.